**Q: Step 1 of the code-migration skill in Anthropic's Claude Code Migration Kit: who does what, and in what order?**

Step 1, creating the map and the rules, runs once feasibility and the judge (the check that runs against old and new code) are signed off. The skill gives Claude three jobs:

1. Adapt a `scripts/depmap_*` script for the ecosystem being migrated from, using `prompts/01`.
2. Copy `templates/RULEBOOK.md` to `migration/RULEBOOK.md` and draft it with the human.
3. Run `prompts/02` for the gap inventory.

Each ends at its own sign-off gate. In the rulebook, the policy decisions belong to the human, while Claude surveys the codebase for the facts.